The pre-request gate is how Claude Managed Agents enforces a session budget. Ahead of every model request, the platform checks whether consumed list cost (spend at public list rates) has reached the cap, and it pauses the thread if so. A request that crosses the cap is allowed to complete, which lets the final cost exceed the cap by at most one model request per running thread. Async tools widen that margin: scripts and calls still open at the cap can continue and push the cost further. The budget therefore bounds new work and is not an exact stop.